# Lab: assemble a no-batch IAM policy for Claude Platform on AWS, then adapt it for an API key

In this lab you build a custom policy for Claude Platform on AWS (Anthropic-operated Claude, reached through AWS) that permits real-time inference and refuses batch processing. The first version assumes SigV4 authentication.

**Part 1.** Write four statements under `"Version": "2012-10-17"`.

```json
{
  "Version": "2012-10-17",
  "Statement": [
    {
      "Effect": "Allow",
      "Action": [
        "aws-external-anthropic:CreateInference",
        "aws-external-anthropic:CountTokens",
        "aws-external-anthropic:GetModel",
        "aws-external-anthropic:ListModels",
        "aws-external-anthropic:GetWorkspace"
      ],
      "Resource": "arn:aws:aws-external-anthropic:*:*:workspace/*"
    },
    {
      "Effect": "Allow",
      "Action": ["aws-external-anthropic:ListWorkspaces", "sts:TagGetWebIdentityToken"],
      "Resource": "*"
    },
    {
      "Effect": "Allow",
      "Action": "sts:GetWebIdentityToken",
      "Resource": "*",
      "Condition": {
        "ForAnyValue:StringEquals": {
          "sts:IdentityTokenAudience": [
            "https://api.anthropic.com",
            "https://platform.claude.com"
          ]
        },
        "StringEquals": {
          "aws:CalledViaLast": "aws-external-anthropic.amazonaws.com"
        }
      }
    },
    {
      "Effect": "Deny",
      "Action": [
        "aws-external-anthropic:CreateBatchInference",
        "aws-external-anthropic:GetBatchInference",
        "aws-external-anthropic:ListBatchInferences"
      ],
      "Resource": "*"
    }
  ]
}
```

**Part 2.** Find the two AWS STS actions. They are present because the platform's gateway calls STS as your principal, receives a JWT and passes it on to Anthropic. `sts:TagGetWebIdentityToken` carries no condition. `sts:GetWebIdentityToken` stands alone in the third statement, where its conditions admit the token request only if the gateway makes it and it names one of Anthropic's two audiences.

**Part 3.** Suppose the principal now authenticates with a Claude Platform on AWS API key. Edit the second statement so that it reads:

```json
{
  "Effect": "Allow",
  "Action": [
    "aws-external-anthropic:ListWorkspaces",
    "aws-external-anthropic:CallWithBearerToken",
    "sts:TagGetWebIdentityToken"
  ],
  "Resource": "*"
}
```

`CallWithBearerToken` works at the authentication layer, has no route, and does not bind to a workspace ARN, which is why it joins the `"*"` statement. Leave both STS grants in place, since API key callers need them just as SigV4 callers do.